# A tour of the effort levels on Claude Sonnet 5.5, bottom to top

Effort sets how much Claude Sonnet 5.5 thinks, and it also shapes how the model finishes agentic work, meaning tasks carried out over many steps and tool calls.

**`low`.** Thinking stays short, and the model can report a change without verifying it. It is a possible starting point for chat and other latency-sensitive work, since higher effort delays the start of the reply.

**`medium`.** This is the other starting option for latency-sensitive work, and the one for well-specified agentic coding or multistep tool use. On long agentic tasks, `low` and `medium` share a tendency: Claude Sonnet 5.5 is more likely to halt and consult the user before finishing.

**`high`.** The Claude API default, and the place to begin when a workload is neither agentic nor latency-sensitive. Harder or longer agentic tasks move up to it. From any lower start, raise effort if quality calls for it.

**`xhigh` and `max`.** Claude Sonnet 5.5 is especially thorough here. With the task complete, it can open further rounds of review and verification, sometimes using subagents if the harness supplies them, and it can make related fixes noticed on the way. That costs time and tokens. Routine jobs belong at `high` or lower, where such behavior seldom appears.

**Leaving room for thinking.** Thinking counts against `max_tokens` whether or not its content is returned to you, so a ceiling chosen for a request without thinking can truncate the reply. Allow for the thinking and the answer together. For agentic coding, use the model's maximum of 128,000 and stream the response.